Developers calling Claude Sonnet 5.5 or Claude Haiku 5.5 through the Claude API need adaptive thinking if they plan to recover from a "bound to a different conversation" error with `"drop_block"`. The required configuration is:

```json
"thinking": {"type": "adaptive"}
```

No other thinking type on these two models works with the field that holds that option. The field is `thinking.block_binding`, a beta feature sent with the `thinking-binding-controls-2026-08-01` header.